**My request to Claude's usage analytics breaks in curl as soon as I add `group_by[]=model` to the URL. What am I missing?**

Most likely `--globoff`. Parameter names in the beta Usage and Cost Analytics API, such as `group_by[]` and `models[]`, contain `[]`, and curl needs that flag to send them. Raw calls also need the header `anthropic-beta: analytics-usage-cost-2026-08-24` on every request, including each later page.

```bash
curl --globoff \
  "https://api.anthropic.com/v1/organizations/analytics/usage?starting_at=$START&ending_at=$END&group_by[]=model" \
  -H "x-api-key: $ANTHROPIC_API_KEY" \
  -H "anthropic-beta: analytics-usage-cost-2026-08-24"
```

This example is for a Console organization with an Admin API key in `ANTHROPIC_API_KEY`, and `START` and `END` hold the range. The same two extras apply to `/v1/organizations/analytics/cost`. The SDKs and the `ant` CLI send the beta header for you.